**Exercise with solutions: five organizations, five retention outcomes**

Anthropic stores the content it captures from local sessions (Claude sessions on users' machines, which Claude Enterprise organizations read through the Compliance API). Custom retention periods are set in claude.ai under **Organization settings**, on the Data and privacy page. For each invented organization below, work out how long captured content is stored.

1. No custom period, HIPAA readiness not enabled.
2. An 8-year period for all data, HIPAA readiness not enabled.
3. A 1-year period for projects only, HIPAA readiness not enabled.
4. HIPAA readiness enabled, with a 2-year period for chats.
5. HIPAA readiness not enabled, and a chat period raised from 1 year to 3 years last week.

**Solutions**

1. Six years from capture, the default.
2. Eight years. A finite period for chats or for all data replaces the default in either direction, longer or shorter.
3. Six years. Periods for projects or artifacts have no effect on local sessions.
4. Thirty days from capture. With HIPAA readiness the 6-year default is not used, and a custom period takes over only when it is shorter than 30 days.
5. It depends on the message. Each one is stored for the period in force when it was captured, so content that already expired under the 1-year setting does not return. The opposite edit is visible at once: when a period is shortened, the endpoints stop returning activity older than the new period as soon as the setting changes.

In every case the organization that ran the session determines the period, and the period applies to each inference call separately. A long session sheds its oldest calls first and disappears from the endpoints after its last call ages out.